**I thought Anthropic kept maybe two Opus models live at a time. How many can I actually call?**

Six. Opus has more current models than any other Claude family, and each one has the status Active on the Claude API:

- `claude-opus-5-6` (Claude Opus 5.6)
- `claude-opus-5-5` (Claude Opus 5.5)
- `claude-opus-5` (Claude Opus 5)
- `claude-opus-4-8` (Claude Opus 4.8)
- `claude-opus-4-7` (Claude Opus 4.7)
- `claude-opus-4-6` (Claude Opus 4.6)

Their token limits are identical. Every one of the six takes a context window of 1M tokens and can return up to 128K output tokens, so switching from `claude-opus-4-6` to `claude-opus-5-6` changes neither limit. None of them has a dated full ID listed, which makes the alias the string to send.